A seating-chart editor for wedding planners has two gestures to automate. Sliding a guest's name onto a table is one straight motion. Drawing a curved aisle means holding the button through several points.

Claude's browser use tool (`browser_toolset_20260801`, a client toolset that your application executes) handles each differently. For the straight motion, `left_click_drag` takes `from` and `target`, presses at `from`, drags to `target`, and releases, all in one call. For a custom drag, `left_mouse_down` presses and holds the left button at a coordinate, and `left_mouse_up` releases it at a coordinate. Between them, `mouse_move` can carry the pointer along the aisle.

Every position in these drag members is a `CoordinateTarget`: `from` and `target` on `left_click_drag`, and `target` on both mouse-button members. Element references aren't part of their input. Check the coordinates against your viewport in the executor, since the API doesn't validate them.